`./scripts/link`, the anthropics/anthropic-cli script that links the `ant` CLI to a different version of the Anthropic Go SDK, has a default target. Run without any arguments, it uses `../anthropic-go`. Its counterpart is `./scripts/unlink`, which undoes the link.

```sh
$ ./scripts/link      # defaults to ../anthropic-go
$ ./scripts/unlink    # undoes the link
```